`IMeetingAICompanionController` is the controller at the center of the AI Companion example for the Zoom Meeting SDK for Windows. That example ships in the Zoom plugin, a partner-built Claude plugin kept at `partner-built/zoom-plugin` in Anthropic's knowledge-work-plugins GitHub repository. According to the example, the controller provides Level 3 sub-helpers, meaning helper objects an app obtains from the controller, for AI-powered meeting features. Two features are covered: Smart Summary, which generates meeting summaries, and AI Query, which answers questions about meeting content.

```cpp
IMeetingAICompanionController* aiCtrl = meetingService->GetMeetingAICompanionController();
```